**Q: Which events did the Compliance API Activity Feed start filtering by email domain, and can I widen the coverage again?**

The filter applied to activities that belong to a member's account. These include sign-outs, account deletions, and sign-ins by email link or social login. Starting November 13, 2026, the Activity Feed recorded them only when the member's email address was on a domain that your parent organization had verified. Before that date, it recorded them for every member.

You widen the coverage by verifying more domains: once a domain is verified, these activities are recorded for the members whose addresses are on it. Be aware that verifying a domain can affect SSO (single sign-on), so check that effect before you verify one.